Quick conversion into a skill is the criterion Anthropic used when picking first Claude Cowork tasks for each department. After a team has carried out such a task manually a few times, it can soon be encoded as a Level 2 skill. Until then it is a Level 1 entry point, one real deliverable Claude creates from actual files and systems. The guide "Deploying Claude across your organization" lists these tasks as its starting points by function.